**Built-in guard: refusals and blocks stay in place**

Claude Code's built-in guard preserves two kinds of stop when a mod that isn't your organization's approves Claude's tool call through the `tool.check` event. By default, a call that a deny rule refuses stays refused. A call that a `PreToolUse` hook blocked also stays blocked, whichever settings file the hook comes from. The guard loads by default with managed settings, a `managed-mcp.json` file, or a Team or Enterprise `/login` as the session's credential.